Marisol maintains a recipe app and has four Claude Code tasks running in the background. To find out where each one stands, she has been opening every conversation and scrolling to the bottom, which eats ten minutes each round.

Agent view, a research-preview screen in Claude Code that lists all background sessions, removes that step. She opens it from her shell:

```bash
claude agents
```

Every row carries a one-line summary written by a Haiku-class model. The line tells her what the session is doing, what it needs, or what it produced, with no transcript opened. A working row shows what the session says it's doing, for example "Adding swept-AABB checks to CollisionSystem". A blocked row shows the question the session is asking, such as "double jump or wall climb?", so she can see which task is waiting on a decision from her.